**Anthropic PHP SDK 0.47.0**

`workspace_id` was added as a request option in version 0.47.0 of the Anthropic PHP SDK, released on 2026-09-04, and it serves multi-workspace credentials. That version also added Claude Tag category and user breakdowns to usage reports. For Managed Agents, it raised the limit on a vault refresh token to 8192 characters.